Kwame is reviewing a teammate's pull request for a Terraform-managed agent. He needs to know which delegation abilities are on by default, and whether deleting a line puts one back to its default.

The relevant block is `multiagent.multiagent_20261001` in the `anthropic_beta_agent` resource of the Anthropic Terraform provider. It has three optional settings. `advisor` controls whether the session's primary thread can consult an advisor model, and it defaults to disabled. `subagents` controls whether the agent can spawn session threads, and it defaults to enabled. `workflows` controls whether the agent can start workflow runs, and it also defaults to enabled.

Deleting a line resets nothing: removing any of the three from the configuration keeps the current value. If the pull request drops an enabled `advisor` setting, the advisor stays enabled, so Kwame asks for an explicit `advisor = { disabled = {} }` instead.